**Claude's turn ended, a result arrived, and a risky call followed**

The sequence can look like consent: Claude stops, a `user` message enters the conversation, and Claude then calls a refund tool. No person agreed to anything if that message carried only late results from async tools (results delivered long after their calls), since the application sent it on its own. On Claude Platform, such a message is never grounds for treating the risky call in Claude's following response as approved.